Order matters when a Claude Console organization wants to read its Activity Feed: turn on the Compliance API first, then create the key. A key made earlier does not pick up `read:compliance_activities` later. Safety Cases and Safety Notices follow a similar rule, requiring a key made while the Safety Cases API is available to the organization. The reason is that a Console Admin API key's Compliance API scopes are assigned at creation and never grow.